**I'm adding a token script to a plugin entry in my Claude Code marketplace. Where does `headersHelper` go, and is anything else required?**

Put `headersHelper` beside `source` in the entry, at the same level, and add `"strict": false`. Claude Code requires that setting on any `marketplace.json` plugin entry that sets `headersHelper`, the command whose printed JSON object is sent as the download's HTTP headers. The feature needs Claude Code v2.1.238 or later.

```json
{
  "name": "my-plugin",
  "strict": false,
  "source": {
    "source": "archive",
    "url": "https://registry.example.com/plugins/my-plugin-2.1.0.zip"
  },
  "headersHelper": "/opt/bin/mint-registry-token.sh"
}
```

Here `my-plugin` is downloaded as a zip from the registry, and `/opt/bin/mint-registry-token.sh` supplies the headers for that download.